**My Zoom Video SDK web app can't get the camera or mic going. What usually causes that?**

The Video SDK web reference in the partner-built Zoom plugin, published in the anthropics/knowledge-work-plugins repository on GitHub, names three causes under its troubleshooting entry "Camera/Microphone Not Working". The first is that browser permission was denied. The second is that the device is in use by another app. The third is that no hardware is available. The same three causes cover both the camera and the microphone. The Zoom Video SDK for Web is Zoom's toolkit for building custom video experiences in the browser, where you control the UI, branding and user experience.